Among its test fixtures, the On-Call Kit (the GitHub repository anthropics/oncall-kit from Anthropic) includes a fabricated incident thread that follows one alert from start to finish. A bot raises the alert, a responder checks the `mq.depth` panel, coordinator logs and the releases feed, names "upstream CI slowdown backpressure" as the root cause, records the fix as "waited; tuned batch size" and closes the thread once metrics return to baseline. None of this happened: the person, the 2026-05-23 date and the details are fictional, as the thread's own title states. This fixture is INC-2015, stored at `test-fixtures/corpus/threads/INC-2015.md`.